**`allowed_hosts` when a web tool has no list**

`allowed_hosts` acts as the boundary for a web tool that has no domain list of its own in a `limited` Claude Managed Agents (beta) environment. The tool then returns pages and search results from those hosts only. Setting `allowed_domains` on the tool is still recommended. An entry in `allowed_hosts` is never reserved for the web tools: a host added so that `web_fetch` or `web_search` can use it is opened to code in the sandbox as well.